Preparing a quarterly summary, a backend team lead at a travel booking firm wants three things from her code-scanning tool: the list of issues and where each one stands, the record of past runs, and the regular timetable she had set up.

Only the first came across when her project moved from the earlier version of Claude Security to the latest one. According to the Claude changelog entry dated November 23, 2026, findings are copied with their status, but scan history and schedules aren't. She can report on each finding and its status from the latest version. The past scans and her schedule won't appear there, and since the earlier version is retired and can't be opened, she can't go back to it to view them.